For a quarterly engineering review, Svetlana Petrova is listing the experimental Claude features that her warehouse-robot scheduling tool relies on, along with when each came out. She has started digging through old commits to guess the dates.

The names themselves usually carry the answer. Experimental Claude API features, called betas, are enabled by name in the `anthropic-beta` header, and those names typically follow the pattern `feature-name-YYYY-MM-DD`. The first part names the feature, and the date is the day the beta was released.

Read that way, `managed-agents-2026-04-01`, required on `/v1/agents`, `/v1/sessions` and `/v1/environments`, was released on April 1, 2026. Likewise `mcp-tunnels-2026-06-22`, required on `/v1/tunnels`, dates from June 22, 2026.

The pattern is typical rather than guaranteed, so her list needs room for a name that doesn't fit it. In requests, she keeps each name exactly as documented.